**Q: In the Zoom Meeting SDK, `role=1` is a regular attendee and `role=0` is the host, correct?**

It is the other way around. The Meeting SDK triage intake in the partner-built Zoom plugin for Claude gives `role=0` for joining a meeting as an attendee and `role=1` for starting a meeting as host. The host case carries an extra check: someone starting as host needs a ZAK (Zoom Access Key) when the platform or SDK flow requires it. During triage, the intake therefore asks whether the developer is joining or starting, and, if they are starting as host, whether they have a ZAK where one is required.